**Our backend runs the search before it ever calls Claude. Is building a tool around it still necessary to get cited answers?**

Not with the Messages API. It offers two delivery routes for `search_result` blocks, the content blocks that carry your retrieved text with a source and title. When the content is already fetched or cached, as yours is, place the blocks directly in the `content` of a user message. The other route suits dynamic RAG (Retrieval-Augmented Generation): you define a custom tool, Claude calls it at runtime, and the tool result returns the blocks. Either way, set `"citations": {"enabled": true}` on each block. The direct route is a Messages API option, since Managed Agents takes these blocks only in tool results.